Priya edits a small newsletter and likes trying new online software before most people have heard of it. She pays for these subscriptions herself, so she wonders whether Claude can be connected to a place that gathers discounts on such tools for people like her.

Dealpuffin matches that description. It is a plugin listed in the Claude marketplace, and its listing sums it up in one line: "Saas coupon marketplace for early adopters". SaaS means software as a service, the kind of software used online by subscription, and early adopters are people who take up new products first, as Priya does.

The listing is at https://claude.com/marketplace/plugins/dealpuffin. It has an "Add to Claude" link, which opens in a new tab, and that link is where Priya would start.